Sensor logs from a faulty soil probe were uploaded by three agronomists at a farming cooperative, each to a claude.ai chat with code execution on so that Claude could plot the readings. The cooperative's developer wants the bad data out of the Claude Enterprise organization and plans a single file delete.

One call is not enough here. When a file is uploaded to a chat with code execution on, the chat keeps a copy for running code, and the Compliance API's Delete file endpoint does not delete that copy. The way to remove it is to delete each chat that uses the file.

For the cooperative, that means three requests of the form `DELETE /v1/compliance/apps/chats/{claude_chat_id}`, one per agronomist's chat. Each needs the `delete:compliance_user_data` scope and permanently deletes the chat's messages and attached files too, with no recovery window. Anything worth keeping should be fetched first with Get chat messages.